Febrile illness, treatment with another investigational drug or intervention, and smoking or tobacco use can each exclude a person from a trial when they fall within a time frame the protocol writer fills in. Other sample grounds are pregnancy or lactation, a specific device such as a cardiac pacemaker, current use of disallowed concomitant medications, known allergic reactions to study intervention components, and any physical or psychological condition or exam finding that precludes participation. Together they form the customizable example list in Section 5.2 Exclusion Criteria of the NIH-FDA Phase 2/3 protocol template, found in Anthropic's anthropics/healthcare clinical-trial-protocol skill.